A Claude Enterprise admin who wants custom Skills in claude.ai and Claude Cowork checked automatically for security problems can enable that from claude.ai. Open **Organization settings**, go to the Policy settings page, and switch on **Plugin security scanning**. Enabling it is recommended wherever it is available, though manual vetting with the Agent Skills review checklist is still needed, since automated scanning only adds to it.